**Q: I'm new to stats. I thought look-ahead bias in Anthropic's `/validate-data` skill meant a trend flips when you split the data into groups. Is that right?**

No, that description belongs to Simpson's paradox. The `/validate-data` skill in Anthropic's Data Analyst plugin, which checks an analysis before it goes to stakeholders, defines Simpson's paradox as a trend that reverses when data is aggregated versus segmented. Look-ahead bias is a separate trap, defined as "Using future information to explain past events."

A third trap on the same list concerns outliers that disproportionately affect averages. For that one, the skill raises a question for the reviewer to consider: should medians be used instead?